On a three-person team behind a sheet-music marketplace, the one backend developer dreads copying keys between terminals. He wants Claude connected to the catalog MCP server in Kubernetes without touching a credential himself.

For MCP tunnels on Claude Platform (research preview, access by request), the recommended route is programmatic access in the Anthropic Helm chart. The chart's setup component takes the cluster's projected ServiceAccount token and authenticates to the Tunnels API through Workload Identity Federation. It then fetches the tunnel token, generates a certificate authority (CA) and a server certificate, registers the CA with Anthropic, and stores everything in a Kubernetes Secret. None of those secrets pass through his hands.

His part is the prerequisite: a federation rule whose scope is `workspace:manage_tunnels`.